Suppose a web app should show one notice when a Claude API call hits a rate limit and another when it fails from overload. In Ruby, both cases can be caught with the same exception class and separated by a Symbol: `:rate_limit_error` for the first, `:overloaded_error` for the second, with further values for other failures. The Anthropic Ruby SDK puts that Symbol in the `.type` field of `Anthropic::Errors::APIStatusError`.

```ruby
notices = { rate_limit_error: "Too many requests", overloaded_error: "Service is busy" }

begin
  client.messages.create(model: :"claude-opus-5-6", max_tokens: 16000, messages: chat)
rescue Anthropic::Errors::APIStatusError => e
  puts notices.fetch(e.type, "Request failed")
end
```